**I assumed Conditional Access checks each Claude request against the user's current laptop and network, like when they open Outlook. Is that how it works?**

No. Microsoft Conditional Access policies do apply to Claude's Microsoft 365 connector, but not always the way they apply to someone working directly in Microsoft 365. When a user connects, Entra evaluates your policies against their sign-in. Every later request is made by Claude's servers.

In Anthropic's testing, Entra evaluates those later requests as coming from Anthropic's outbound IP addresses. They identify the member and carry the device recorded when the member connected, not the member's current device or network.